Marisol, a newsroom's tools editor, reads the guidance Claude has been given in the copy desk's Slack channel and finds paragraphs she never wrote. She wants to know where each layer of text was added and in what order.

In Claude Tag, instructions add up: the text of every settings level that sets them is joined, broadest first. The Anthropic Terraform provider's `anthropic_beta_claude_tag_slack_channel` data source reflects this by making `sources.instructions` an Attributes List rather than a single object. The list names every settings level that contributes text to `instructions`, broadest first, in the order the text is joined. When no level contributes, the list is empty. Marisol sets `include_inherited` to `true` so that the levels above the channel count.

```hcl
data "anthropic_beta_claude_tag_slack_channel" "copy_desk" {
  id                = var.channel_id
  include_inherited = true
}

output "instruction_levels" {
  value = data.anthropic_beta_claude_tag_slack_channel.copy_desk.sources.instructions
}
```